`pyright` and `mypy`, two Python type checkers, are useful when a project upgrades the Anthropic Python SDK from `0.x` to v1. After the upgrade, either one flags almost every v1 breaking change as an error. That output works as a migration checklist, even in a project that does not normally run a type checker. The coverage is nearly complete, though not total, so a clean run does not prove that every change has been handled.